**Q: I was scanning the Zoom plugin's Clips reference for a way to delete a clip and didn't see it in the Clips group. Where is it, and what kind of delete does it do?**

It's grouped under a different tag. The Clips reference in the partner-built Zoom plugin for Claude lists the delete operation as the only entry under the Single tag:

```http
DELETE /clips/{clipId}
```

The operation ID is `DeleteClip`, and the summary reads "Delete a clip(soft delete)", so the Zoom Clips API performs this deletion as a soft delete. `{clipId}` is the ID of the clip to delete. The path is the same one used by `GET /clips/{clipId}` (`GetClipById`), which gets a clip and is listed under the Clips tag.